**Q: Can Claude in Slack tell me what's happening in a different channel, or do I have to go ask it over there?**

You can ask from your own channel by naming a public channel, because Claude Tag's Slack search covers the public channels in the workspace:

```text
@Claude summarize the last week of #product-feedback and pull out anything about the export flow.
```

There is one limit. Search returns what it finds, which is not necessarily everything in the channel. For Claude to read a channel's full history, it must also be a member of that channel. The answer is posted in your own channel, where later sessions read it, so a half-formed question doesn't have to go in the team's channel.